**Q: I'm building a Zoom Contact Center tool that deals with engagement recordings. Checking on a recording and controlling it are both recording tasks, so I assume one engagement scope handles both?**

They fall under two different scopes. The classic OAuth scopes reference in the Zoom plugin for Claude (`anthropics/knowledge-work-plugins`) lists Poll an engagement recording's status under `contact_center_engagement:read:admin`, whose only other API is Get an engagement's survey.

Control an engagement's recording is listed under `contact_center_engagement:write:admin`, together with Update an engagement and Start an engagement. The read scope is described as "View all contact center engagement information" and the write scope as "Manage all contact center engagement information".